**Q: How far does Anthropic's IP Counsel Plugin go on patent claims?**

It does not draft them. Patent claim drafting is intentionally out of scope for the IP Counsel Plugin (`ip-legal`) in Anthropic's claude-for-legal repository. The plugin's README says it works well alongside a patent prosecution specialist and does not replace one. It describes prosecution with claim strategy as a specialist craft that needs a patent agent or patent attorney and should not be outsourced to a generalist tool.

The README limits the plugin's patent work to freedom-to-operate (FTO) triage, which asks whether someone else's patent blocks a product, along with IP clause review in agreements, portfolio renewal tracking and infringement triage.